**Code review disagreement: swap `temperature` for `top_k`, or drop both?**

*A teammate's pull request for Claude API version `2026-10-21` deletes `temperature` and adds `top_k` so that our product blurbs keep some variety. I'm not convinced. Who's right?*

Your doubt is justified. Version `2026-10-21` of the Claude API removed `temperature`, `top_p` and `top_k` together, so trading one for another still ends in a 400 error. Anthropic's recommended replacement is to omit all three from the request and guide the model through prompting. For the blurbs, that means stating the goal in the prompt itself, for example: "Write five product descriptions, each with a different opening and a different selling point." Ask your teammate to remove the `top_k` line and move the intent behind it into the prompt text.